Firestore Native is a plugin that appears in the Claude plugin marketplace on claude.com. According to its listing, it lets users connect to Firestore databases and interact with them, along with the collections and documents they hold. The listing carries the label "Anthropic verified" and sums up the plugin in a single line: "Connect and interact with Firestore databases, collections, and documents."